Jonas wrote a Model Context Protocol (MCP) tool, `generate_report`, and exposes its priority argument as a header so his infrastructure can favor urgent jobs. He assumes that a header he defined himself is looser than the built-in ones.

SEP-2243 (MCP header standardization for Streamable HTTP, created 2026-02-04) says otherwise. Custom headers come from the `x-mcp-header` annotation in a tool's `inputSchema`:

```json
"priority": {
  "type": "string",
  "description": "Request priority: low, normal, or high",
  "x-mcp-header": "Priority"
}
```

They follow the same validation rules as standard headers such as `Mcp-Method`. When a value for the parameter is provided, the client MUST include the header, here `Mcp-Param-Priority: high`, and the server MUST validate that it matches the body. Jonas adds that comparison to his server. SEP-2243 is a Final, historical document, and the current MCP specification is authoritative.